Claude Console authentication is the Claude Code setup for organizations that prefer API-based billing. The organization uses its existing Claude Console account or creates a new one, then adds users by either of two methods. One is a bulk invite from the Console's Members page at platform.claude.com/settings/members, using **Invite to organization**. The other is setting up single sign-on (SSO).